Before adding "don't narrate between steps" to the prompt of a playlist-curation agent, a music-app developer searches its Claude API responses for that narration. The text blocks hold none, yet short notes about each step turn up elsewhere in the response.

Some Claude models write progress updates, and on those models the notes written between tool calls come back as thinking blocks. The Thinking documentation lists which models do this, so the developer looks for the agent's model there. The next step is reading the migration notes for that target model, before adding any instruction to drop commentary between tool calls.

After that reading, the instruction remains a candidate to test where nobody reads the notes. It saves output tokens but can cost quality on long tasks, where commentary can help the model stay on track, so the eval, the agent's quality test set, decides.